# Comparison: two meanings of 404 on the transparency log

The Access Transparency transparency log is a beta Compliance API feature that records Access Transparency events in a signed, append-only log. A `404` from it can mean two things, and each has its own point of escalation.

| | No log yet | No covering checkpoint yet |
|---|---|---|
| Affects | All transparency log endpoints | The inclusion proof for one just-served event |
| Reason | The first recorded Access Transparency event creates the log | The event was served moments before a checkpoint covering its position was published |
| Response | Wait for the first event | Retry after a short delay |
| Escalate | More than a few days after the Activity Feed first shows such an event | When the proof is still missing a day later |

A checkpoint is the log's signed commitment to its entries, and an inclusion proof links one event to it.

**The first case in practice.** `axt-verify`, Anthropic's open-source verifier, exits with status `3` while the log does not exist, which is expected. The escalation clock starts when the feed shows an Access Transparency event, even one without a `transparency_log_leaf_index`.

**The second case in practice.** `axt-verify events FILE`, which checks events you already hold, waits up to a minute for a covering checkpoint and exits `3` if none is published. Run it later. The same uncovered event on two runs at least a day apart counts as a verification failure.

**Status `3` has other causes.** It also covers an unexpected response, a state or `--save` file that could not be written, and network errors, rate limiting or server errors that outlasted the retries. The `run` command saves what it verified, so rerunning keeps that progress. Escalate a persistent `3` once any run has succeeded.